**How can I tell whether I've seen every member of an RBAC group?**

*Question:* So I called the members endpoint for one of our RBAC groups and got a list back, which is great. But how do I know if that's everyone or if there are more people waiting on another page?

*Answer:* Read the `has_more` field. In the response of the Claude API's beta List RBAC Group Members endpoint, `has_more` is a boolean that indicates whether there are more results in the requested page direction. When it is `true`, further members remain, and you fetch them by sending the response's `next_page` token as the `page` query parameter. When the response shows `"has_more": false`, there are no more results in that direction. Access to the RBAC Groups API is limited to Claude Enterprise organizations.